**`toolrunner.NewBetaToolFromJSONSchema` in the Claude Go SDK**

`toolrunner.NewBetaToolFromJSONSchema` defines a tool for the Go SDK's tool runner, a beta feature that runs tools when Claude calls them. It belongs to the package `github.com/anthropics/anthropic-sdk-go/v2/toolrunner` and takes three arguments in order: the tool name, a description and a handler function. Two values come back, the tool and an error.

```go
type CalculateSumInput struct {
	A int `json:"a" jsonschema:"required,description=First number"`
	B int `json:"b" jsonschema:"required,description=Second number"`
}

calculateSum, err := toolrunner.NewBetaToolFromJSONSchema(
	"calculate_sum",
	"Add two numbers together.",
	func(ctx context.Context, input CalculateSumInput) (anthropic.BetaToolResultBlockParamContentUnion, error) {
		return anthropic.BetaToolResultBlockParamContentUnion{
			OfText: &anthropic.BetaTextBlockParam{Text: fmt.Sprintf("%d", input.A+input.B)},
		}, nil
	},
)
if err != nil {
	log.Fatal(err)
}
```